# The npm reinstall window and `EACCES` in Claude Code

To host background sessions, Claude Code runs its own binary as a separate process, the background service. If the binary can't be run, opening a session from agent view fails with a message such as:

```text
Couldn't start the background service: spawn background service: EACCES: permission denied, posix_spawn '/usr/local/lib/node_modules/@anthropic-ai/claude-code/bin/claude'
```

Starting a session with `/background` or `claude --bg` shows the same reason inside `Couldn't reach the background service (...)`.

Despite the words "permission denied", on an npm installation the usual cause is timing. `npm install -g @anthropic-ai/claude-code` was replacing the binary at that moment, and either the user or the auto-updater may have launched it.

Claude Code on an npm installation tries to absorb this window by waiting for the reinstall and retrying on its own. The wait lasts up to ten seconds. It extends to as much as two minutes while an npm install of Claude Code is visibly still running on the machine, which covers another Claude Code process downloading an update. If the install takes longer still, the failure names the update:

```text
Claude Code is being updated by npm on this machine (still not runnable after 2 min, EACCES) — try again when the update finishes
```

Older versions were less patient. Before v2.1.246, Claude Code failed at once. Before v2.1.257, the wait ended at ten seconds in every case, so the error appeared while another Claude Code process was still downloading an update.

To recover, wait a few seconds, or until the update finishes if the message mentions one, then open the session or dispatch again. An error that persists with no npm install running means your user can't run the installed binary. Check the permissions of the binary and its directory, or reinstall Claude Code.